**For our rollout checklist I wrote "bucket shows Active = done." Is that a good enough test?**

No, replace that line. A customer-owned bucket for Enterprise Frontier Safeguards (EFS, in beta) can show as **Active** in the Claude Console's **Storage destinations** before a workspace's change to that bucket takes effect. The status therefore doesn't mean that objects are arriving.

A better checklist item looks at the bucket itself. Send test requests with no sensitive data until new objects arrive under `slab/` or `safeguards-data/slab/`, then wait 10 more minutes. If a different workspace already sends data to the bucket, those objects don't confirm this workspace's change, so ask your Anthropic account team before sending real traffic.